Roadmap planning, an announcement or release communication, a poll to build community consensus, and a feature request explained with its context and rationale all need more structure and length than a real-time chat offers. In the Model Context Protocol (MCP) project these topics go to GitHub Discussions. SEP-994, the communication guidelines created on 2025-07-17, assigns that channel to structured, long-form conversation.